**Q: I want to add buttons to my bot's messages the way the Zoom plugin's Team Chat example does. What does a button look like in code, and how do I tell which one was pressed?**

Each button in the Zoom plugin's Team Chat chatbot example is an object with three fields: `text`, `value` and `style`. The `demo` command passes three of them to `sendMessageWithButtons`, using the styles `Primary`, `Default` and `Danger`:

```javascript
buttons: [
  { text: 'Option A', value: 'option_a', style: 'Primary' },
  { text: 'Option B', value: 'option_b', style: 'Default' },
  { text: 'Cancel', value: 'cancel', style: 'Danger' }
]
```

The `value` field identifies the pressed button. The click handler, `handleButtonClick`, receives it as `actionItem.value`, so pressing "Option A" delivers `option_a`.